Fast mode for Claude Opus 5 in Claude Code is a research preview. That status has three consequences: the feature may change based on feedback, its availability and pricing are subject to change, and the underlying API configuration may evolve. Fast mode itself is a high-speed configuration that costs more per token and is toggled with `/fast`. Issues and feedback go through Anthropic support.